Users of Claude Desktop on 3P (third-party mode) can record their colors, fonts, and components a single time and have Claude carry them into new slide decks and designs. An administrator permits this with the boolean `artifactsDesignSystemsEnabled`, which the app calls "Allow design systems" and which exists from version 19.9903.0. Setting it changes nothing unless Artifacts is already on, along with at least one of Design and Slides.